**I opened a worker's own event stream and found `agent.thread_message_received` holding the coordinator's instructions. Shouldn't that event contain results?**

Not on that stream. In Claude Managed Agents (beta), a subagent runs in a child thread, and the child's stream describes messages from the child's side. The coordinator's task arrives at the child, so the child's stream records it as received.

One delegated task therefore appears under two names:

| Stream | Event for the delegated task |
|---|---|
| Primary (session-level) | `agent.thread_message_sent` |
| Child thread | `agent.thread_message_received` |

Any handler that treats `_received` as "a subagent finished" gives wrong answers on a child stream, because there the event can be the incoming assignment. Have the handler know which thread's stream it is reading before it interprets the direction.